**The `spend_limit` object in an approval response**

`spend_limit` describes a configured cap on metered spend for one scope and period in the response of the Claude API's Approve Spend Limit Increase Request endpoint. It has `"type": "spend_limit"` and the fields `id`, `amount`, `auto_raise`, `created_at`, `currency`, `is_enabled`, `period`, `scope` and `updated_at`. `scope` says what the limit applies to. For a per-user limit it looks like this:

```json
{"type": "user", "user_id": "user_01WxYzAbCdEfGhJkMnPqRsTu"}
```